**Pulling an organization's Claude data all at once**

Sometimes an organization on Claude Enterprise wants its data in bulk rather than examined one case at a time. That job belongs to the Primary Owner role, and it does not go through the Compliance API, which is a different record that carries conversation content. The capability for retrieving the organization's data wholesale is called a full data export.